Problems that show up only with a particular version of Zoom's Linux Meeting SDK are to be debugged from logs, so the advice for bot developers is to "Log everything". A companion recommendation covers the running bot: it parses SDK error codes and changes what it does in response. Both items belong to the resilient bot checklist for Meeting SDK Linux in the partner-built Zoom plugin, part of the anthropics/knowledge-work-plugins repository on GitHub.